**Could a 404 from `client.organization.rate_limits.list(model=...)` mean that we're allowed to use the model but Anthropic hasn't put it in a group?**

No. In the Rate Limits API, part of Claude's Admin API, any model that your organization has access to matches its rate limit group, the set of models sharing one set of limits. The 404 error means that the string you passed as `model` matched no group at all.

To see which strings do match, call the Python SDK method without the filter and read the `models` lists, which hold every model ID and alias counted against each model group:

```python
import anthropic

client = anthropic.Anthropic()

for entry in client.organization.rate_limits.list():
    if entry.models:
        print(entry.models)
```

Compare your string with that output character by character.